**Four mistaken beliefs about the Claude API bash tool**

*"Naming my tool `bash` is enough."* The name alone switches nothing on. A custom tool called `"bash"` is treated as any other user-defined tool and lacks the built-in behavior. That behavior comes from declaring the Anthropic-defined type `bash_20250124`.

*"A typed SDK forces me to describe the tool by hand."* Ready-made types exist. C# uses `Tools = [new ToolBash20250124()]` from `Anthropic.Models.Messages`. PHP takes `tools: [new \Anthropic\Messages\ToolBash20250124()]`. Go wraps the parameter as `anthropic.ToolUnionParam{OfBashTool20250124: &anthropic.ToolBash20250124Param{}}`, and Java calls `.addTool(ToolBash20250124.builder().build())` with the class from `com.anthropic.models.messages`.

*"The API runs the command and remembers my shell."* It does neither. Bash, like the text editor tool, is client-executed: Claude's response holds a `tool_use` block requesting an action, your code performs it locally, and you send the outcome back as a `tool_result`. The API is stateless, so the shell session that one turn leaves behind for the next is maintained by your application. The same holds for the filesystem behind the text editor.

*"Every call contains a command."* The `tool_use.input` object has two possible shapes:

```json
{"command": "<string>"}
```

```json
{"restart": true}
```

A handler that reads `command` immediately has nothing to read on a restart request. Look for `restart` first, reset the session and answer with a confirmation string. In all other cases run `command` and return stdout and stderr together. That string is untrusted model output, so it should execute only in an isolated environment such as a container, a VM or a restricted user account.